**What `defer_loading` does to a tool declaration**

`defer_loading` marks a tool as deferred in the Claude API's mid-conversation tool changes beta. It sits next to `name`, `description` and `input_schema`, as in this Python list:

```python
tools = [
    {"name": "get_forecast", "description": "Get 5-day forecast",
     "input_schema": {"type": "object", "properties": {"city": {"type": "string"}}},
     "defer_loading": True},
]
```

A deferred tool is known to the request but stays out of the model's context until a `tool_addition` block surfaces it. The beta requires `inline-tools-2026-09-15` or `mid-conversation-tool-changes-2026-07-01` and excludes Claude Sonnet 5.